`kubectl exec` runs the tunnel client's `doctor` diagnostics on a Helm install of a Claude Enterprise MCP tunnel:

```bash
kubectl -n mcp-tunnel exec <pod> -c tunnel-client -- \
  /tunnel-client doctor --config /etc/tunnel-client/config/tunnel-client-config.yaml
```

Fill in `<pod>` with a pod that isn't Ready. The command is meant for a pod whose status is `Running`. Any other status belongs to the fixes for a rollout that doesn't finish. If your install has a different name, put it where `mcp-tunnel` appears.